**How to Grow from One Cluster to a Fleet with the Ankra Plugin**

The Ankra plugin in the Claude marketplace includes commands and skills that suit a team moving from a first Kubernetes cluster to several. One workable order is shown here.

1. **Create the cluster.** Run `/ankra-new-cluster`. Standing up a new Ankra cluster with this command involves provider, region and instance family, then GitOps, ingress, DNS and TLS.

2. **Ship code to it.** Run `/ankra-ship-service` for the repository that holds the service. The intended result is a live, verified deployment on Ankra Pipelines, and the command also wires day 2.

3. **Protect the state.** Apply the `ankra-backups` skill to the stateful stacks. It places their backups in a backup vault and handles restores from it. Vaults are managed under this command:

   ```
   ankra backup vaults
   ```

   These vaults are S3-compatible buckets. Migration data moves through them as well as cluster backups.

4. **Capture what works.** When a cluster stack is working, run `/ankra-profile`. The command turns that stack into a stack profile for the fleet, one that is parameterised and can be reused.

5. **Promote changes.** Run `/ankra-promote` to take a change from dev or staging to production. It is meant for a change that has been verified, and its target can be one cluster or many.

Steps 4 and 5 both reach beyond a single cluster but handle different things. A profile captures a working stack for reuse, while a promotion moves a verified change into production.